**Q: I'd like to avoid pasting tokens and hand-registering certs for our MCP tunnel. Can the deployment do that itself?**

Yes. The option is called programmatic access, and it is the recommended way for a tunnel stack to authenticate to the Tunnels API on Claude Platform, where MCP tunnels are in research preview. You set up Workload Identity Federation while creating the tunnel. The stack then mints short-lived API tokens from your identity provider, fetches the tunnel token, and generates and registers a CA certificate automatically.

Three things must be in place:

- permission to manage federation rules
- a registered OIDC issuer
- a federation rule with the `workspace:manage_tunnels` scope

The alternative is the manual flow, in which you handle the token and certificates yourself.